During a code review, Tomasz sees a colleague's comment that reads only "see 1850". He knows it refers to some proposal for the Model Context Protocol (MCP), and he has been scrolling a long table and trying search engines to find the text.

He can go straight to it by number. The comment points to a Specification Enhancement Proposal (SEP), the primary mechanism for proposing major changes to MCP. Every SEP is reachable on the Model Context Protocol docs site at this path:

```
/seps/<number>
```

For his case, the path is:

```
/seps/1850
```

That address opens SEP-1850, "PR-Based SEP Workflow". The same pattern works for any other proposal: Tomasz puts the digits after `/seps/`, so SEP-932 is at `/seps/932` and SEP-2663 is at `/seps/2663`.